# Resuming a self-hosted session from the commits Claude pushed

A Stop hook can get Claude to commit and push in a Claude Code self-hosted environment, but having a resumed session begin from those pushed commits on the session's branch takes a runner setting as well. It has to be applied to all runners in the environment. It also comes with limits, and anyone running behind a self-hosted Agent Proxy should first read up on the Git and GitHub limits that apply there. The setting, part of the Team and Enterprise public beta, is the `--push-outcome-on-release` flag.